Dana runs platform engineering at a logistics company whose Claude Code sessions send their traffic through a proxy in the company network. She wants less request detail to reach Anthropic and has started sketching a second filter to sit in front of it.

The self-hosted Agent Proxy already offers three tools for this. Before it forwards a session's request, the proxy sends Anthropic a check, which is a description of that request. Dana can redact or strip header values to keep them out of the check, and redact query values on a best-effort basis. A request hook, which runs for hosts other than `api.anthropic.com`, keeps a whole request from being sent when it blocks or answers it. A secret reference keeps a secret on the proxy's side. What Claude reads and writes in a session still reaches Anthropic, for example in the transcript.